# Briefing: Connectors and Citation Tags in `ip-legal`

**Subject.** How the IP Counsel Plugin (`ip-legal`) in Anthropic's claude-for-legal repository reaches outside tools, and how that affects the citations in its drafts.

**What ships.** Five connectors come configured in the plugin's `.mcp.json` file:

| Connector | Provides |
|---|---|
| Solve Intelligence | Patent and non-patent literature search, SEP technical standards, prior art, claim analysis |
| CourtListener | U.S. court opinions, PACER dockets, citation verification |
| Descrybe | Primary law research by concept or wording, citation treatment, quoted-language verification |
| Slack | Searching messages, reading channels, finding discussions |
| Google Drive | Searching, reading and fetching documents |

**How citations are tiered.** The plugin labels each citation by where it came from, so that a reviewer's verification time goes where it matters. Anything retrieved through CourtListener or Descrybe is tagged with that source and can be traced back to it. Citations drawn from the model's knowledge or from web search receive `[verify]` or `[verify-pinpoint]` instead. Those should be checked against a primary source before anyone relies on them.

**What happens with no research tool.** Operation continues, but the reviewer carries more of the checking. All citations are tagged `[verify]`, and the reviewer note that sits above each deliverable states that sources weren't verified.

**Recommended order.** The plugin's README puts it this way: "Connect a research tool first — the citation guardrails depend on it."